**From stdin JSON to a container variable**

A worker in a per-session container for Claude Managed Agents (beta, self-hosted) looks for its session credential in its environment. When a shell script launches that container, the script reads the `secret` field from the work item JSON on standard input and passes it in as `ANTHROPIC_WORK_SECRET`, for that session's sandbox only:

```bash
ANTHROPIC_WORK_SECRET="$(jq -r '.secret // empty')"
export ANTHROPIC_WORK_SECRET
exec docker run --rm \
  -e ANTHROPIC_SESSION_ID -e ANTHROPIC_WORK_ID \
  -e ANTHROPIC_ENVIRONMENT_ID -e ANTHROPIC_BASE_URL \
  -e ANTHROPIC_WORK_SECRET \
  your-image
```

This is how the secret travels when work is claimed with `ant beta:worker poll --on-work`.